**Q: I installed the Claude Code Setup plugin. Where does it get its ideas for which MCP servers to suggest, and is that list all it can recommend?**

The Claude Code Setup plugin lives at `plugins/claude-code-setup` in the GitHub repository anthropics/claude-plugins-official, and its claude-automation-recommender skill carries a reference file, `references/mcp-servers.md`. That file lists common MCP servers and the project signals that call for each one. MCP stands for Model Context Protocol, and the file describes MCP servers as extending Claude's capabilities by connecting to external tools and services.

The list isn't meant to be complete. A note in the file says these are common servers and tells Claude to use web search to find MCP servers specific to the codebase's services and integrations.